`append` and `load` are the two methods that every Claude Agent SDK `SessionStore` must implement, and an object with just these two is a minimal valid store. `append` takes a `SessionKey`, which addresses one transcript, plus an array of entries, and resolves with nothing. `load` takes the key alone and resolves with the stored entries or `null`. The TypeScript signatures are:

```typescript
append(key: SessionKey, entries: SessionStoreEntry[]): Promise<void>;
load(key: SessionKey): Promise<SessionStoreEntry[] | null>;
```

Python uses `async def` methods with the same names, where `append` returns `None` and `load` returns `list[SessionStoreEntry] | None`.